Two friends in Recife are starting a small bakery together. One proposes signing their supplier agreements by phone, and the other, curious, asks which country's rules such a signature is built around and which laws are named.

For RIA Sign, the plugin that sends documents from Claude for electronic signature via WhatsApp, the Claude marketplace listing gives a specific answer. According to the RIA Sign listing, its signatures follow Brazilian law, and it names two legal instruments: Lei 14.063/2020 and MP 2.200-2/2001. The listing states that the signatures are at the simple or advanced level. Those are the two levels it names, and Brazilian law is the only framework it cites. The listing adds that each completed document gets a certificate page with an audit trail and a public verification link.